When the Claude app being evaluated is able to read the flow directory, where a custom results page for an eval hillclimb is stored, expected answers stay off that page. Otherwise the case's expectation appears next to each displayed grade, as does the grader's reasoning. Both rules govern how grades are presented on a hillclimb results page built beyond `report.html` to report round-by-round improvement.